**Where does the `eu.` or `us.` at the front of my Bedrock model ID come from? I never typed it into Claude Code.**

Claude Code adds it. On the Amazon Bedrock Invoke API, it resolves its built-in default models to cross-region inference profile IDs and prefers a prefix based on your resolved AWS region:

| AWS region | Prefix |
| :- | :- |
| `us-gov-*` (AWS GovCloud) | `us-gov.` |
| `us-*` | `us.` |
| `eu-*` | `eu.` |
| `ap-*` | `apac.` |
| All other regions | `global.` |

Treat this as a preference, not a guarantee. When Claude Code can list your account's inference profiles and a model has none with the preferred prefix, it uses any matching profile for that model.